Tagging a claude.ai project starts with knowing which categories, called tag keys, are active in your Claude Enterprise organization. The Admin API (beta for project tags) returns them with the most recently created first, capped at 20 per response unless more are requested. With your Admin API key stored in `ANTHROPIC_API_KEY`, this Python loop prints each name and ID:

```python
client = anthropic.Anthropic()

for tag_key in client.beta.organization.apps.project_tag_keys.list():
    print(f"{tag_key.key}: {tag_key.id}")
```

The request behind the loop is List Project Tag Keys.